**`WorkloadIdentityCredentials` (Anthropic Python SDK)**

`WorkloadIdentityCredentials` configures an Anthropic Python client for Workload Identity Federation, in which an identity token is exchanged to authenticate to the Claude API. It goes in the client's `credentials` argument. Here `get_sts_web_identity_token` is a function returning an AWS STS token, and the function itself is passed, without calling it.

```python
import os
import anthropic
from anthropic import WorkloadIdentityCredentials

client = anthropic.Anthropic(
    credentials=WorkloadIdentityCredentials(
        identity_token_provider=get_sts_web_identity_token,
        federation_rule_id=os.environ["ANTHROPIC_FEDERATION_RULE_ID"],
        organization_id=os.environ["ANTHROPIC_ORGANIZATION_ID"],
        service_account_id=os.environ["ANTHROPIC_SERVICE_ACCOUNT_ID"],
        workspace_id=os.environ.get("ANTHROPIC_WORKSPACE_ID"),
    ),
)

message = client.messages.create(
    model="claude-opus-5-6",
    max_tokens=1024,
    messages=[{"role": "user", "content": "Hello from AWS"}],
)
```